**I've been playing with the wait tool and really like it. Does it change anything retention-wise if I combine it with a message thread?**

It does. Async tools on the Claude API, meaning `/v1/messages` requests with the wait tool or with `status: "running"` tool results, add no storage of their own when no message thread is involved. They are eligible for zero data retention (ZDR), both Legacy ZDR and the beta Enterprise Frontier Safeguards arrangement (EFS ZDR).

A message thread (`thread`) isn't ZDR eligible. Once async tools run on one, the thread's own retention governs the entire conversation, including the calls that are still running. With or without a thread, async tools are not eligible for HIPAA readiness.